When cleaning up request headers for Claude Fable 5.2, search Claude Opus 4.1 or earlier code for these five beta headers. Claude Opus 4.5 code needs only the first three removed:

```text
effort-2025-11-24
interleaved-thinking-2025-05-14
fine-grained-tool-streaming-2025-05-14
token-efficient-tools-2025-02-19
output-128k-2025-02-19
```

Deleting the third one needs a follow-up. Any user-defined tool that relied on it must have fine-grained streaming turned on individually.